**One of our Google Cloud projects never calls Claude. It just contains the bucket for EFS. Surely we can skip proving we own that one?**

No, it counts. The beta data controls API for Enterprise Frontier Safeguards (EFS) requires proof of ownership for each project that sends requests, and also for each project that holds a key or a bucket. A project containing only the Cloud Storage bucket qualifies, as does one containing only a Cloud KMS key. If project A sends requests and project B holds the bucket, you prove ownership of both. You also need Anthropic's approval to set keys and buckets, and a Claude Console organization that isn't managed through a cloud provider. Your Anthropic account team's setup guide shows how to meet these requirements.